**The Claude Console came with a Marketplace subscription we bought through Google, so doesn't Google count it as one of its own apps? We use Claude Models on Google Cloud (Anthropic managed).**

It doesn't. To Google, the Claude Console is a third-party app, so it falls under the app access settings that your Google Workspace or Cloud Identity administrator manages in the Google Admin console. Depending on those settings, Google can block a person who clicks **Open Claude Console** instead of showing the consent screen. Anyone Google blocks stays unable to use the Claude Console until the administrator allows the app. An administrator who restricts Google services might also need to allow it.